**The two `<Hosts>` lists in the Claude Office add-in manifest**

`<Hosts>` appears twice in the Claude Office add-in's manifest: once at the top level and once under `<VersionOverrides>`. These lists say which Office apps the add-in is included in. The debug command of Anthropic's claude-for-msft-365-install plugin points to them when the add-in shows under "My Add-ins" but has no ribbon button, because the manifest's `<Hosts>` may not include the app in question. It tells the admin to check both lists.